`AnthropicInferenceAccess`, an AWS managed policy for Claude Platform on AWS, is one of the Allow policies that can accompany the Zero Data Retention (ZDR) feature lockdown. The lockdown is a Deny on `aws-external-anthropic:CreateBatchInference` and `aws-external-anthropic:CreateFile` for one workspace ARN, and by itself it gives a principal no permissions at all. The Allow policy supplies the access, and the Deny removes batch creation and file upload on that workspace. A custom policy allowing synchronous inference on a single workspace is another suitable companion.